The `scope` parameter is something a Model Context Protocol (MCP) server can add to its `WWW-Authenticate` challenge, the HTTP header that may accompany a `401 Unauthorized` response. It indicates the scopes required for accessing the resource. In the 2026-07-28 MCP specification, servers can include it but the discovery rules do not require it. The meaning of the scopes and the associated client behavior are defined by the specification's Scope Selection Strategy.